Lucía, a revenue analyst, built an artifact in Claude for her regional managers and wants them to see results drawn from her own data connection. A colleague says that used to be possible, and she asks the administrator what changed.

This depends on the Claude Data live sharing setting, which lets a member show an artifact's viewers results from the member's own connection. The administrator can trace it in the Compliance API with `GET /v1/compliance/activities`. A change appears in the `updates` array of a `ClaudeOrganizationSettingsUpdated` activity under the type `claude_data_live_sharing_enabled`:

```json
{
  "type": "claude_data_live_sharing_enabled",
  "previous_value": null,
  "current_value": false
}
```

The values are optional, nullable booleans. A null `previous_value` should not be read as false: it means the setting had not been set for the organization, so its default applied until this change.